**Q: I remember needing special prefixes on group names for Claude role mapping. Is that still enforced, and which groups do I create?**

There are no longer naming requirements for these groups. Including something like `anthropic-claude-` or `anthropic-console-` in the name is still recommended, because it makes them easier to identify.

For group mappings with Just-in-time (JIT) or SCIM provisioning in Claude or Claude Console, create a group in your Identity Provider (IdP) for each role you want to assign. Unless you're on the single-seat Enterprise plan, create groups for each seat type as well. When adding people, make sure at least one user, including yourself, is in a group that will be mapped to the Admin role in Console or the Owner role in Claude.